**Design note: file access in Claude Science on an Apple silicon Mac**

An Apple silicon Mac can host Claude Science code in three ways, and each treats files differently. For comparison, code in Anthropic's cloud sees only the files attached to the chat.

**Virtual machine (the default in the Claude desktop app).** Code can use chat attachments and the folders you add through **+** > **Add folder** in the message box. Inside an added folder it can read, save and overwrite files. Saving needs app version 19.9903.1 or later. Permanent deletion becomes possible once you allow deleting in that folder.

**Run directly on this Mac.** This setting replaces the virtual machine with a sandbox, so code can use the software you have installed. The cost is that your files are less protected than in the virtual machine. Added folders are read-only here: code can read them but can't change them. The setting needs app version 19.9903 or later; Team and Enterprise plans need 19.28495 or later and an Owner's permission.

**Remote control.** With this connection method, you run one command on the machine. It is the route for using all cores and memory, using the GPU (which needs extra setup on a Mac), or reading large files from your folders. Code runs in a sandbox that limits which files and sites it can reach. It uses files in the folders you name, but chat attachments aren't available on a Mac connected this way. Linux computers can also use remote control and do receive attachments; answer yes when setup asks about an NVIDIA GPU.

A task that writes results into an added folder therefore fits the virtual machine, not **Run directly on this Mac**.